**`messages.append` order after a `tool_use` stop (Python)**

`messages.append` is called twice whenever a manual loop on the Claude Messages API sees `stop_reason == "tool_use"`. The first call adds an `assistant` message whose content is `response.content`. The second adds a `user` message carrying the tool results, produced here by the application's own `execute_tools` function. Every request passes the same `tools`. Async tools do not work with this basic loop.

```python
while True:
    response = client.messages.create(
        model="claude-opus-5-6",
        max_tokens=1024,
        messages=messages,
        tools=tools,
    )
    if response.stop_reason == "tool_use":
        tool_results = execute_tools(response.content)
        messages.append({"role": "assistant", "content": response.content})
        messages.append({"role": "user", "content": tool_results})
    else:
        break
```